An operations engineer at a Kubernetes hardening advisor wants to fetch a customer's Anthropic Verification Portal link from a terminal during a support session. The product runs on Claude Platform on AWS.

That link is an enrollment link, which an end customer opens to connect their user profile to their Anthropic organization. Claude Platform on AWS creates it with its own beta call in place of `POST /v1/user_profiles/{id}/action_urls`:

```
POST /v1/user_profiles/{id}/enrollment_url
anthropic-beta: user-profiles-2026-08-18
```

The request takes no body. The response has the same `url` and `expires_at` fields as `action_urls`.

In the CLI and SDKs, the call is in the beta namespace:

- CLI: `ant beta:user-profiles create-enrollment-url`
- Python: `client.beta.user_profiles.create_enrollment_url()`
- TypeScript: `client.beta.userProfiles.createEnrollmentURL()`

The engineer uses the CLI command, and the product's Python or TypeScript code can use the matching method.